**Does `max_tokens` cover only the visible reply?**

*I sized `max_tokens` for a three-paragraph reply. On difficult questions, the Claude API response ends mid-sentence after one paragraph. Surely the limit applies just to what I can read?*

It applies to more than that. Thinking and text count together, and a `stop_reason` of `max_tokens` means that the two combined reached the limit. A value that fits the answer alone is often too small once Claude thinks about a hard request, which explains why your difficult questions are the ones that break off.

Pick the fix by asking whether the reasoning was needed. If it was, raise `max_tokens`. If the request didn't call for that much thought, lower effort so that more of the limit remains for the answer.